In a Slack Connect channel, which is a channel your Slack workspace shares with another company, Claude Tag leaves out several things. It doesn't search your workspace, look up people or channels, or read other channels. It doesn't publish artifacts, the web pages hosted on claude.ai, and it doesn't set up routines. Routines that were set up in the channel before it was shared don't run there either.